A deprecation notice catches Darnell's eye on a Friday afternoon. He maintains a university lab's automation, which refreshes an MCP tunnel's credential by calling the Claude Admin API, and he needs to know whether it will break over the weekend.

Existing integrations that call `POST /v1/organizations/tunnels/{tunnel_id}/rotate_token` continue to work during the migration window. They use this header together with the `org:manage_tunnels` scope:

```
anthropic-beta: mcp-tunnels-2026-05-19
```

Darnell's automation already uses both, so the deprecation alone does not stop it while the window is open. The reprieve is temporary, because the endpoint will be removed after the window. Its replacement is `/v1/tunnels` on the Claude API, which takes the `anthropic-beta: mcp-tunnels-2026-06-22` header and a WIF token with the `workspace:manage_tunnels` scope. He can plan that migration as upcoming work.